**MeisterTask MCP server: batch, checklist, and label tools**

The MeisterTask MCP server, which connects a MeisterTask workspace to an AI assistant, has its tools listed on the MeisterTask page of the Claude marketplace. Every listed tool name begins with the prefix `mt_`. Among them are a batch tool, five checklist tools, and four label tools:

```
mt_batch_execute
mt_checklists_create
mt_checklists_list
mt_checklist_items_create
mt_checklist_items_update
mt_checklist_items_delete
mt_labels_create
mt_labels_list
mt_labels_update
mt_labels_delete
```